**Backward compatibility of Tenant Restrictions**

Tenant Restrictions, which let Enterprise plans and Console organizations limit Claude on a corporate network to approved accounts, are backward compatible. Networks where the feature hasn't been configured see no impact. On unmanaged networks, standard authentication continues as before, and existing API key authentication remains unchanged.